**Q: So this is driving me a bit crazy. I'm sure I have the right password, but Zoom's Meeting SDK on my web page keeps saying "Wrong meeting password". What else could it be?**

That message is Error 3004 in the Zoom Meeting SDK for Web. The Zoom plugin's troubleshooting guide, found in Anthropic's knowledge-work-plugins repository, offers three explanations for a seemingly correct password being rejected: space or encoding issues in the password, a password that was changed after you got it, and passing the URL-encoded password directly. Its suggested fix is to parse the invite link and read the `pwd` parameter from it:

```javascript
// Extract password correctly from invite link
const url = new URL(inviteLink);
const password = url.searchParams.get('pwd');
```